Priya is the only lawyer at a small logistics software company, and a supplier's draft agreement has just landed in her inbox. She wants to know where it strays from the terms her company usually accepts and what to push back on.

The review-contract skill, part of the Legal Productivity Plugin in Anthropic's GitHub repository anthropics/knowledge-work-plugins, is built for this job. It reviews a contract against the organization's negotiation playbook, meaning its record of preferred contract terms. It analyzes each clause, flags deviations, generates redline suggestions (proposed edits to the wording) and provides business impact analysis.

The skill states that it assists with legal workflows but does not provide legal advice, and that all analysis should be reviewed by qualified legal professionals before being relied upon. Priya would still need to check the output before acting on it.